**URL policy: arguments, timing and limits**

A URL policy is a function you write for the beta browser toolset in Anthropic's SDKs. You pass it as `url_policy` in Python or `urlPolicy` in TypeScript. The SDK calls it before your driver's `navigate` runs, with two arguments: the call's context, typed `BetaURLContext`, and the URL exactly as Claude wrote it.

```python
from anthropic.tools.browser import BetaURLContext

def url_policy(context: BetaURLContext, url: str) -> None:
    ...
```

Making it production ready is your responsibility. It examines only the URL of each `navigate` call, so it isn't a network control.